**Q: We may run Claude on more than one cloud. Will I have to build a separate JSON payload for each?**

For three platforms, the payload barely changes. Anthropic's Claude Messages API curl examples for Amazon Bedrock, Claude Platform on AWS and Google Cloud (Anthropic managed) send the same body apart from the model ID, and each sets `--max-time 600`. Here is that body with the tool schema shortened:

```json
{
  "max_tokens": 1024,
  "messages": [{"content": "Hello, world", "role": "user"}],
  "model": "claude-opus-5-5",
  "stream": false,
  "system": [{"text": "Today's date is 2024-06-01.", "type": "text"}],
  "thinking": {"type": "adaptive"},
  "tools": [
    {
      "input_schema": {
        "type": "object",
        "properties": {"location": {"type": "string"}},
        "required": ["location"]
      },
      "name": "name"
    }
  ]
}
```

On Amazon Bedrock, `model` becomes `"anthropic.claude-opus-5-5"`. Note that `system` is an array of text blocks, and the tool has a `name` and an `input_schema`. The URL and authentication differ on each platform.